On launch morning at a nonprofit, Owen's automation adds Claude to a campaign channel in Slack while a colleague happens to be adjusting the same channel. His request fails with a conflict, and he wonders whether some of his configuration slipped through.

None of it did. The beta Claude Tag endpoint Set Up Slack Channel (`POST /v1/organizations/claude_tag/slack_channels`) returns HTTP 409 with `slack_channel_set_up_settings_conflict` at `error.details.error_code` when the request set the channel up and something else then changed the channel or removed it. In that case nothing of `settings` was stored.

Owen should treat all the settings he sent as unapplied and check the channel's current state before resending them. One detail matters if the channel was removed: a channel that is removed and set up again has a new `id` starting with `slch_`, and the old one keeps returning 404.